**Questions and answers: leaving the README's path in the StockPilot workshop**

*Can a learner decompose the StockPilot inventory agent differently from the README?*
Yes. The `.claude/CLAUDE.md` of this Code with Claude 2026 workshop treats the README's table as one valid answer among others. Claude Code is told to trace what the evals would say about the proposal, to help try it if it would work, and to explain why if it would not, without simply pointing at the README.

*Which files are worth studying first?*
The 12 legacy tools are in `agents/sandbox_tools.py` (uploaded as `tools.py`), with the local before agent's copy in `agents/before/tools.py`. The 5 skills are at `.claude/skills/*/SKILL.md`, and the Claude Managed Agents helpers are in `agents/cma.py`. Transcripts sit in `evals/reports/<timestamp>/<agent>.json`, and `evals/baseline_starter.json` holds baseline numbers for slow tasks.

*What if the idea needs a new package?*
Use `uv add <pkg>`. The project starts with only `anthropic`, `rich`, `pyyaml` and `python-dotenv`, which `uv sync` installs from `pyproject.toml`, as no requirements.txt exists. A resolution failure in `uv sync` is a reason to look for a proxy that blocks PyPI.

*How is the idea tried out?*
`uv run deploy starter` deploys to Claude Managed Agents and is idempotent. `uv run stockpilot --agent starter "What's the stock for SKU-0042?"` sends an ad-hoc prompt, and `uv run seed` regenerates the data.

*Which outputs are not evidence of a bug?*
`infra: ... (retried N×)` is transient API overload, so that task should be re-run. A `?` under tokens comes from a race in usage capture and leaves the result valid. F3 PASS-SLOW, a right answer over the token budget, is the baseline behavior. A deploy that prints `preview unavailable` still succeeded, and the note only means the key lacks a research-preview feature.